**A vendor offered us their hosted MCP server. Any risk in having our self-hosted Claude Managed Agents server send it agent identity tokens? They're short-lived anyway.**

Yes, there is risk. The token is a JSON Web Token that your server signs to name an agent, and anyone who holds it can act as that agent at the token's audience (the receiver it was issued for) until it expires. A short lifetime narrows that window without closing it, so send tokens only to MCP servers whose operator you trust.

The server's settings file also restricts destinations. In the `agent_identity` section, each audience has a `urls` list of URL prefixes, and those prefixes limit where the server sends a token:

```yaml
agent_identity:
  direct:
    audiences:
      - audience: https://mcp-gateway.example.com
        urls:
          - https://mcp-gateway.example.com
```